# The per-turn token cap in Claude's SWE-bench Pro runs

A coding agent works in turns, and an evaluation harness can limit how many tokens a model uses in one turn. Anthropic's September 2026 SWE-bench Pro runs of Claude Opus 5.5 and Claude Sonnet 5.5, and its runs of Claude Fable 5.2, used a limit of 16,384 tokens per turn. The August 2026 Claude Opus 5 runs used the same limit. How often the cap cut an attempt short varied by model and by effort, the setting that trades cost against intelligence.

**Claude Opus 5.5.** Between September 19 and 20, 2026, the model ran twice each at `low`, `medium` (its default) and `high`, with each pair averaged, and once at `xhigh`. The cap truncated 2 attempts, both at `xhigh`.

**Claude Sonnet 5.5.** On September 24, 2026, it ran twice at `high`, which is its default, and twice at `medium`. No attempt was truncated. Its results cover 478 problems, as do the Claude Sonnet 5 results shown beside them.

**Claude Fable 5.2.** This model has one run at `low` and one at `high`, its default on the Messages API. At `high`, the cap cut off 8 of 463 attempts, and each counted as a failure; at `low` it cut off none. A safety monitor in the evaluation environment halted one more `high` attempt before it finished. That attempt was also scored as failed, though the changes made up to that point passed the tests. Omitting it would put `high` at 96.5%.

The Fable 5.2 costs carry a separate caveat. Customer-style metering was applied to each attempt's token totals rather than request by request, which makes those costs estimates.

Across these runs, truncation appeared only in Opus 5.5 at `xhigh` and Fable 5.2 at `high`.